**Q: We've enabled matter workspaces in the commercial-legal plugin. Where do vendor reviews get saved, and can one matter's files be read during another's review?**

With workspaces on, the vendor-agreement-review skill (anthropics/claude-for-legal) tells Claude to load the active matter's `matter.md` for matter-specific context and overrides. Outputs are written to that matter's folder:

```
~/.claude/plugins/config/claude-for-legal/commercial-legal/matters/<matter-slug>/
```

On separation between matters, the instruction is explicit: never read another matter's files unless `Cross-matter context` is `on`. With that setting anything other than `on`, the files of other matters are off limits during the review.